**Answering quick tools while slow ones are still working**

Listing a repository's packages is quick, while a test suite takes minutes. A Claude Messages API loop built on async tools replies to both kinds of call without delay, but with different content. For the quick call, `list_packages`, the Python loop sends the finished answer, whether or not slow work is in progress:

```python
{
    "type": "tool_result",
    "tool_use_id": call.id,
    "content": "api, web",
}
```

For the slow call, `run_tests`, there is no outcome yet. The loop launches the tests in the background and returns a `tool_result` marked `"status": "running"`, which is known as a running result.